**Messages API features marked "Yes" for ZDR and HIPAA**

Citations, search results (the `search_results` source), data residency (`inference_geo`), effort (`effort`), fast mode (`speed: "fast"`), mid-conversation system messages (`role: "system"`) and token counting (`/v1/messages/count_tokens`) are fully eligible for zero data retention (ZDR) and for HIPAA readiness in the Claude Messages API. ZDR here means both Legacy ZDR and Enterprise Frontier Safeguards (EFS) ZDR, which is in beta and assessed for `api.anthropic.com` only. Fast mode keeps ZDR whatever the speed setting. Mid-conversation system messages leave nothing stored server-side after the response. With a Covered Model, one that normally requires 30-day retention, Legacy ZDR applies only if the organization qualifies.